Unit economics health is indicated by how many months of revenue it takes to earn back the cost of winning a customer, a figure called CAC payback period. The cost itself, customer acquisition cost (CAC), adds marketing and sales spending together and divides by new customers. The speed of deals through the pipeline is pipeline velocity, and the dollar value of created opportunities is pipeline generated. These definitions are from the performance-report skill, found in the marketing plugin of Anthropic's knowledge-work-plugins repository.